A new colleague who tries to sign in to Claude for Government and sees Almost there has not been placed in any organization yet. The tenant administrator can open Identity and access, find the attempt in the Rejected sign-ins list, and use Test in preview to check for a match. What is missing is a routing rule, the setting that assigns people to an organization and that new people need before they can sign in. The setup wizard handles these rules in its Routing step.